The message that logging in isn't set up on this server can appear in the console of a self-hosted Claude Managed Agents server, the webpage served at the server's API address. It means an administrator still needs to set up sign-in. That one-time work covers single sign-on with the terminal login, HTTPS for the console, and the console's address in the identity provider application.